**Which tools does the Revax MCP give Claude?**

The Revax MCP, which connects Claude to Revax's tax research platform for accountants and professional tax advisers, provides seven tools. They are `get_conversation`, `get_excerpt`, `get_research_progress`, `list_my_projects`, `research`, `search_documents` and `search_my_conversations`. Revax's marketplace listing describes the platform's features as full tax research with cited answers, fast document search across the connected knowledge base, retrieval of cited passages for verification, and access to the user's own past research conversations.